A school-timetabling vendor already has an active MCP tunnel on Claude Platform, the research preview feature that links a workspace to private Model Context Protocol (MCP) servers. A developer starts sketching a special client for sending requests through it from Python.

No tunnel-specific request format is needed. The MCP connector is the feature that calls tunneled servers from the Messages API, and it treats them like any other remote MCP server. Only the `url` differs: its host is `<subdomain>.<your-tunnel-domain>`, and its path depends on the upstream server. With the Python SDK, in the tunnel's workspace:

```python
client = anthropic.Anthropic()

response = client.beta.messages.create(
    model="claude-opus-5-6",
    max_tokens=1000,
    messages=[{"role": "user", "content": "List Monday's free rooms."}],
    mcp_servers=[
        {
            "type": "url",
            "url": "https://rooms.YOUR_TUNNEL_DOMAIN_HERE/mcp",
            "name": "rooms",
        }
    ],
    tools=[{"type": "mcp_toolset", "mcp_server_name": "rooms"}],
    betas=["mcp-client-2025-11-20"],
)
```

The tunnel does not authenticate to the server. If the server requires credentials, the connector's `authorization_token` option covers that.